**Removing a spam or malicious MCP server listing**

A spam or malicious Model Context Protocol (MCP) server that appears in the MCP Registry, which is in preview, can be taken out by the people who maintain the registry. Anyone wanting to know which kinds of content are subject to removal will find that spelled out in the registry's Moderation Policy. This hands-on removal by maintainers is the spam prevention mechanism called manual takedown, and it complements namespace verification and the limits placed on free-form fields.